**What is Speeda, and what does it add to Claude?**

Speeda is a connector in Claude's marketplace, listed at claude.com/marketplace/plugins/speeda. It brings Speeda's business intelligence on companies, industries and markets directly into AI apps and tools. The listing names four kinds of material in its summary: standardized company financials, industry reports, expert insights and startup data. The marketplace page has an "Add to Claude" button for adding the connector. Its tools, which are named functions such as `get_company` and `get_industry_report`, cover lookups on companies, financial data, disclosures and industry research.